**Where a slash-command workflow records its progress**

A workflow built from Claude Code slash commands needs somewhere to record how far it has got. Anthropic's plugin-dev plugin suggests one file per plugin with two parts. YAML frontmatter holds fields like `workflow`, `stage`, `started`, `environment`, `branch`, `commit`, `tests_passed` and `build_complete`, and a Markdown body shows the current stage and which steps are finished or waiting:

```markdown
Current stage: Testing
Started: 2025-01-15 10:30 UTC

Completed steps:
- ✅ Validation
- ✅ Branch check
- ⏳ Testing (in progress)

Pending steps:
- Build
- Deploy
- Smoke tests
```

The command-development skill's advanced-workflows reference uses the `.local.md` suffix for this file and names its example `.claude/plugin-name-workflow.local.md`.